**Q: Got a 400 back from updating an org API key on the Claude API. My JSON looks fine, so what else could it be?**

Read `error.details.error_code` in the response body. The beta Update API Key endpoint, `POST /v1/organizations/api_keys/{api_key_id}`, has two error codes of its own that come with HTTP status 400: `org_api_key_limit_exceeded` and `workspace_api_key_limit_exceeded`. Both use the same status, so only the code tells you which one you hit. If neither code is there, remember that the endpoint can also return the Claude API's general HTTP errors, and check your body: `name` must be 1 to 500 characters, and a `status` string must be `"active"`, `"archived"` or `"inactive"`.